Yesterday the script ran; today, in a fresh terminal window, it has no credentials. A teacher building an autonomous quiz generator for chemistry classes chose a key over browser sign-in and typed it into the shell once.

For Claude Managed Agents (beta) on the Claude API, an API key is an alternative to signing in with the `ant` CLI. He creates a Claude API key and sets it as an environment variable:

```bash
export ANTHROPIC_API_KEY="sk-ant-..."
```

Both the Claude SDK and the `ant` CLI read `ANTHROPIC_API_KEY` automatically, so his Python code passes no key:

```python
from anthropic import Anthropic

client = Anthropic()
```

The `export` applies only to the current shell session, which explains the failure in the new window. He can run it again there. Setting the key for every new shell, or on Windows, is a separate configuration step.